**Whether your own tools were called decides how the turn ends**

An executor model may ask its stronger advisor model for guidance and have the response end before that guidance comes back. When the executor also called one of your client tools in that turn, send the `tool_result` blocks, and the pending consultation executes as that next request begins; this case carries `stop_reason: "tool_use"`. When nothing of yours is awaited, a resultless `server_tool_use` block remains and resuming triggers the advisor; this is `stop_reason: "pause_turn"`. Both apply to the Claude API's beta advisor tool, `advisor_20260301`.